**Deleting a Claude Tag Bundle Domain: which IDs go in the URL?**

Two identifiers, both strings and both path parameters of the beta Claude API's Delete Bundle Domain method:

- `bundle_id` identifies the Bundle. Its value starts with `capp_`.
- `domain_id` identifies the Bundle Domain that you are deleting. Its value starts with `apr_`.

They fill the path in that order:

```
DELETE /v1/organizations/claude_tag/bundles/{bundle_id}/domains/{domain_id}
```

The prefixes give you a quick check against swapped values. The `capp_` identifier comes after `/bundles/`, and the `apr_` identifier comes after `/domains/`. The `domain_id` parameter takes that `apr_` identifier, so have it at hand before calling.